**Q: Where on disk does the privacy-legal plugin put my matter files? I'd like to look through them myself.**

For this plugin from Anthropic's claude-for-legal repository, all matter data lives under one configuration directory:

```
~/.claude/plugins/config/claude-for-legal/privacy-legal/
```

At the top of that directory is `CLAUDE.md`, which holds the practice-level practice profile. Below it, the `matters/` folder contains one subfolder per matter, at `matters/<slug>/`, where the slug is the matter's short lowercase name, such as `acme-msa-2026`. Closed matters sit apart from these, in `matters/_archived/<slug>/`. The archived folders can still be read, but those matters are not active.